# Pre-Release Checklist: Custom Tools Called from Workflow Threads

Use this list before shipping a Python client that executes custom tools for Claude Managed Agents workflow runs (beta, header `managed-agents-2026-04-01`). In a workflow run, many agents work in their own session threads, and a custom tool call reaches your client as an `agent.custom_tool_use` event.

**1. The handler fires on the event itself.** Don't queue calls until the session goes idle. A run's thread can be waiting on your client while the session status remains `running`.

**2. Permission is checked before anything executes.** Read `evaluated_permission`. Run the tool on `allow`. On `ask`, send the decision first and run the tool only after approval. Any other value means the tool doesn't run.

```python
match event.evaluated_permission:
    case "allow":
        allowed = True
    case "ask":
        allowed = approved_by_user(event.name, event.input)
        client.beta.sessions.events.send(session_id, events=[{
            "type": "user.tool_confirmation",
            "tool_use_id": event.id,
            "result": "allow" if allowed else "deny",
        }])
    case _:
        allowed = False
```

**3. The output references the call, and refusal is survivable.** The API can refuse a result that arrives late, so the send needs a handler for `anthropic.BadRequestError`.

```python
if allowed:
    try:
        result = call_tool(event.name, event.input)
        client.beta.sessions.events.send(session_id, events=[{
            "type": "user.custom_tool_result",
            "custom_tool_use_id": event.id,
            "content": [{"type": "text", "text": result}],
        }])
    except anthropic.BadRequestError as error:
        print(f"Answer to {event.name} refused: {error.message}")
```

Here `approved_by_user` and `call_tool` are functions that you write.

**4. The cost of serial handling is accepted.** This code processes a single call at a time, so every other call waits while a person decides. The call under review can also close during that wait, for instance after an interrupt or when the server archives its thread. The code above executes the tool anyway.